**Decision guide: which Financial Datasets tool fits the question?**

Financial Datasets appears among the plugins of the Claude marketplace with the short description "Access stock market data." Anyone who wants it can add it to Claude from its listing page, claude.com/marketplace/plugins/financial-datasets. This guide matches common research questions to the plugin's tools by their names.

**If the question is about who owns a stock,** choose by the kind of holder.
- Company insiders: `get_insider_ownership` is named for ownership and `get_insider_trades` for trades.
- Institutions (investing organizations): the tools are `get_institutional_investors` and `get_institutional_holdings`.
- Beneficial owners: the tools are `get_beneficial_owners` and `get_beneficial_ownership`.
- Index funds, which track a market index: the tool is `get_index_fund`.

**If the question is about what a company has filed or reported,** look at the filing, earnings and KPI tools. A KPI is a key performance indicator.
- Filings: the plugin includes both `get_filings` and `get_filing_items`.
- Earnings: the tool is `get_earnings`.
- KPIs: three tools apply, named `get_kpi_guidance`, `get_kpi_metrics` and `get_kpi_non_gaap`. Non-GAAP refers to measures outside generally accepted accounting principles.

**If the question is about the company in general or its share price,** start with `get_company_facts` or `get_stock_price`. For news coverage, the plugin has `get_news`.

**If the question is about the economy,** two names fit. One is `get_interest_rates`, and the other is `get_macro_data`, where "macro" is short for macroeconomic.

A single research task in Financial Datasets can touch several of these branches. Comparing insider trades with a share price, for instance, points to `get_insider_trades` and `get_stock_price` together.